**Could someone walk me through what a complete exchange looks like when Claude repairs a bug using the text editor tool? I can't picture the order of things.**

Take Anthropic's worked example, where `claude-opus-5-6` is asked through the Messages API to fix a syntax error in `primes.py`. It produces three responses.

1. The first has `stop_reason: "tool_use"` and calls `view` on `primes.py`. The application reads the file and returns its contents in a `tool_result` block.
2. The second also stops with `"tool_use"` and calls `str_replace` to add the colon missing from a `for` line. The application makes the edit and confirms it.
3. The third has `stop_reason: "end_turn"` and holds only a text block, with no tool call. It explains that line 19 in `get_primes` lacked a colon and shows the line before and after.